# List Callbacks Versus Single-User Callbacks in the Zoom Plugin's Linux Video SDK Example

User events in the Zoom plugin's Linux session-join example (anthropics/knowledge-work-plugins on GitHub) reach the `BotDelegate` class in two shapes. Some callbacks carry a list of users, and others carry one user.

**Callbacks with a list.** `onUserJoin`, `onUserLeave`, `onUserVideoStatusChanged` and `onUserAudioStatusChanged` take an `IVideoSDKVector<IZoomVideoSDKUser*>* userList`, the SDK's vector of user pointers. All four share one loop:

```cpp
if (!userList) return;
int count = userList->GetCount();
for (int i = 0; i < count; i++) {
    IZoomVideoSDKUser* user = userList->GetItem(i);
    if (user) {
        printf("  User: %s\n", user->getUserName());
    }
}
```

They differ in their first argument and in the loop body:

| Callback | First argument | Per-user work |
|---|---|---|
| `onUserJoin`, `onUserLeave` | `IZoomVideoSDKUserHelper*` | Print `getUserName()` |
| `onUserVideoStatusChanged` | `IZoomVideoSDKVideoHelper*` | Log the change; a comment marks this as where to subscribe to video if needed |
| `onUserAudioStatusChanged` | `IZoomVideoSDKAudioHelper*` | Get an `IZoomVideoSDKAudioStatus*` from `user->getAudioStatus()`, null-check it, print `isMuted()` |

**Callbacks with one user.** Role and name changes pass a single `IZoomVideoSDKUser*`, so no loop is needed, and a null check on that pointer comes before any printing:

| Callback | What it prints |
|---|---|
| `onUserHostChanged(IZoomVideoSDKUserHelper*, IZoomVideoSDKUser*)` | The new host's name |
| `onUserManagerChanged(IZoomVideoSDKUser*)` | The name and the result of `isManager()` |
| `onUserNameChanged(IZoomVideoSDKUser*)` | The user's new name |

Of these three, only the host-change callback also receives an `IZoomVideoSDKUserHelper*`.